**Q: My read is that "DRI-ing Your Career" on claude.com offers prompts to think with rather than a fixed answer. Correct?**

Yes. The description of the October 13, 2026 webinar says the topic is personal, "so there are no clear answers," and that the session offers structures and prompts to help attendees figure out what makes sense for them. It also argues why the subject matters now. A person's career was always their own, the description says, but when the market was hot it didn't seem necessary to think about it: "Now you do." DRI means Directly Responsible Individual. The webinar's views are those of its speakers, Jean Hsu and Cate Huston, not Anthropic's.